**I'm new to working with AI. Am I supposed to check everything it gives me equally hard, or can I just trust it?**

Neither extreme fits. AI is capable, but it has limitations, so Anthropic's AI Fluency guidance is to adjust your level of scrutiny to the task. Three things determine how closely to look:

- what you are asking the AI to do
- what the stakes are
- how verifiable the output is

Weigh these each time instead of applying one fixed level of checking. If you write an AI diligence statement, a note disclosing AI's role and your responsibility for the final work, describe the review that you actually carried out.